The finance director at an acquiring company asks the legal team who is responsible for the extra payments the sellers may earn later, and when the money held back at closing gets released.

Anthropic's claude-for-legal repository answers this through the corporate-legal plugin's integration-management skill. On `--init`, the skill has Claude extract the Required Consents deadline and the escrow release date or dates from the purchase agreement. Any earn-out measurement and payment dates go into `pa_dates.earnout_milestones` in the tracker file, with the owner always set to "finance":

```yaml
  earnout_milestones:
    - description: "[milestone]"
      measurement_date: "[YYYY-MM-DD]"
      payment_date: "[YYYY-MM-DD]"
      owner: "finance"   # always finance — legal tracks date only
```

So the finance director's team owns the earn-out, and legal tracks only its dates. The consent deadline and escrow date are stored under `pa_dates` as `required_consents_deadline` and `escrow_release`.